Claude Code artifacts are live web pages built from a session's context, and Anthropic's June 18, 2026 announcement suggested uses by role. For legal and open source work, it proposed a license audit of every third-party dependency that flags copyleft. For privacy, it proposed a data-flow map of where personal data is collected, stored and logged across the code. For security, the idea was findings that each link to the exact line of code. For FinOps and platform finance, it was a map of cloud resources and cost drivers drawn from infrastructure-as-code such as Terraform.